**Reply to a proposal: "Send the support agent through batch and halve the bill"**

Hi Tomas,

Your proposal covers two uses of our Claude API support agent, and they deserve different answers.

The live use, where a customer types a question and waits, has to stay synchronous. Batch processing delivers results asynchronously within 24 hours. Please read that number as an expiry and not as a delivery guarantee; it is no SLA, and we cannot build a customer-facing response on it.

The second use, regrading last quarter's closed tickets, is unattended and worth pursuing. The obstacle is that the agent looks up orders and articles through tool calls as it works. Each batch request is a single shot, with no tool loop in the middle. We can sometimes get around this by gathering the tool inputs first (the order record, the relevant articles) and sending everything in one flattened request. That is a redesign, not a setting, and Claude will reason differently when the material is supplied up front.

On the money, your estimate is plausible. Anthropic's cookbook works through such a flattening, and it came to roughly half the cost of the interactive setup, although its pass rate held less firmly. You also asked whether we would lose the benefit of caching our long policy prefix. The pricing works in our favor: the 50% batch discount covers cache reads and cache writes along with all other tokens, so it compounds with prompt caching. The uncertainty is whether hits occur, since they are only best-effort within a concurrent batch.

I suggest flattening a sample of tickets and comparing cost per completed task against the current agent.

Ines